**Q: I'm streaming Claude Fable 5 with server-side fallback on. If the safety classifier cuts in halfway, do I throw away the text I already showed the user?**

No. With server-side fallback, nothing already streamed is discarded. After a mid-stream block, the final message holds the partial Fable 5 output, then a `{"type": "fallback"}` content block marking the switch, then the fallback model's continuation. Check `stop_reason` afterwards: `"refusal"` means every model in the fallback chain refused. In the Python SDK:

```python
from anthropic import Anthropic

client = Anthropic()
with client.beta.messages.stream(
    model="claude-fable-5",
    max_tokens=1024,
    messages=[{"role": "user", "content": "Hello, world"}],
    betas=["server-side-fallback-2026-06-01"],
    fallbacks=[{"model": "claude-opus-4-8"}],
) as stream:
    final = stream.get_final_message()

if final.stop_reason == "refusal":
    print("the whole chain refused")
else:
    print("".join(b.text for b in final.content if b.type == "text"))
```